**Q: I'm curious what kinds of documents end up in front of Anthropic's lawyers for marketing review. I'd guess it's mostly blog posts?**

Blog drafts are only one part of the mix. Anthropic's August 28, 2026 post "How Anthropic employees use Claude Tag" describes a legal review queue whose marketing collateral ranges from one-paragraph social copy to 2,500-word blog drafts. The same queue also holds planning documents with a dozen-plus tabs and email series with multiple variants across multiple touchpoints. All of this flows through review alongside the launch assets, which can number in the dozens in the days before a product launch. At Anthropic, Claude Tag, the product that lets people tag @Claude in chat tools like Slack, examines every one of these marketing assets first in a dedicated channel.